**My sandbox display is larger than 1920×1200. What will the Computer Toolset Quickstart's driver do with it?**

It will refuse it. The example VNC driver in anthropics/claude-quickstarts does no scaling: screenshots send the whole screen as it is, and at connection time the driver rejects a screen wider than 1920 or taller than 1200. It also doesn't handle a screen that changes size while it is connected. The README notes that a larger screen may need scaling to fit the model's image limits, and the coordinates then have to be scaled back. The example leaves that work out, so give it a display within the limit, such as 1280×800.